**Models list has no `next_page`. How do I continue?**

*Sessions paging works with `page`. The Models response shows `first_id` and `last_id` instead.*

You've hit the Claude API's other cursor scheme. Most Claude Managed Agents (beta) list endpoints take `page` and return `next_page`, but Models, Message Batches and several Admin API endpoints work with IDs:

| | Request takes | Response returns |
|---|---|---|
| Most Managed Agents lists | `page` | `next_page` |
| Message Batches, Models, several Admin API endpoints | `after_id` / `before_id` | `has_more` / `first_id` / `last_id` |

Code written for sessions won't page through Models, because the field it waits for never appears. Give the ID-based endpoints their own handling, and confirm the exact pagination fields on each endpoint's reference page.